**Smaller Claude tier at medium effort versus bigger tier at medium effort on a hard eval: has anyone measured it?**

One measured migration on a frontier-hard eval ran both. The higher tier at medium effort cleared the pre-registered quality floor by one point and served as the incumbent, the cheapest passing configuration at that stage of the cost search. The mid tier at medium effort came in under the incumbent's cost, but it failed the eval badly. A cell must be cheaper and also pass the floor to take over, so the higher tier's medium cell kept its place. This is one program's result on one eval, so run the comparison on your own workload before assuming the same outcome.